**Q: `/logout` isn't working in Claude Code since we moved to Microsoft Foundry. Did I break my install?**

Nothing is broken. The `/logout` command is unavailable whenever Claude Code is using Microsoft Foundry, because authentication there is handled through Azure credentials. Those credentials come from one of three places: an API key in `ANTHROPIC_FOUNDRY_API_KEY`, a bearer token in `ANTHROPIC_FOUNDRY_AUTH_TOKEN`, or Microsoft Entra ID tokens obtained through the Azure SDK default credential chain, for example from an `az login` session. All three are Azure authentication methods, so the missing command is expected whichever one you use.